Weighing a day of downtime against an uncertain leak, the lead developer at a seed catalog retailer proposes swapping one credential and carrying on. Her worry is that a stranger may now hold both a connection credential and a key file from the machines that link Claude to the inventory server.

That link is an MCP tunnel in Claude Enterprise, and a swap is not the remedy for a compromise. An intruder who has the tunnel's connect token together with a certificate's private key from the tunnel stack, the software the retailer runs in its own cluster or host, can stand up a proxy that Anthropic trusts. Through that proxy the intruder reads the retailer's requests. For this reason the compromise response shuts the tunnel down and puts a replacement in its place.